An astronomy club's website relays Claude's night-sky explanations to visitors piece by piece and never stores the finished text. The site runs in a small container, so the maintainer wants the streaming approach that holds the least in memory.

The Anthropic TypeScript SDK streams with Server-Sent Events (SSE) and offers two calls. `client.messages.stream(...)` adds helpers such as event handlers and accumulation. `client.messages.create({ ..., stream: true })` returns only an async iterable of the stream's events and does not build a final message object, so it uses less memory. The second one fits here:

```typescript
const client = new Anthropic();

const stream = await client.messages.create({
  max_tokens: 1024,
  messages: [{ role: "user", content: "Why does Mars look red?" }],
  model: "claude-opus-5-6",
  stream: true
});
for await (const messageStreamEvent of stream) {
  console.log(messageStreamEvent.type);
}
```

The trade-off is that no complete message is assembled, so any code that later needs one has to build it from the events.